**Budgeting question: is a retried request priced as one unit?**

*Finance wants a forecast before we enable `fallbacks`. One request, one line item?*

Model it by attempt. Server-side fallback lets the API run a classifier-refused request again on another model, and Anthropic describes its billing for each attempt of the request. The response reports that billing, so you can reconcile from it.

Three details matter for a forecast. Prompt caches belong to one model, so the fallback model doesn't read the first model's cache. Each attempt's `max_tokens` caps only its own output. Token counting doesn't accept `fallbacks`, so count with each model's ID instead. The feature is in beta (`server-side-fallback-2026-07-01`) on the Claude API and Claude Models on Google Cloud (Anthropic managed).